**Q: Can I just search the registry for an MCP server's name and install whichever result looks right?**

Don't rely on what looks right. Compare the exact package name against the one given in the server's documentation, and confirm that they match before you install. The danger is typosquatting, where an attacker publishes a package under a name that closely resembles the real one. It is the cheapest attack available against people installing a local Model Context Protocol (MCP) server. A lookalike may even work as advertised while quietly sending your environment variables or files elsewhere, so a server that functions properly is no evidence that you picked the right package. The check has to happen before launch, because a launched server already has code execution on your machine.